A retail chain is opening dozens of stores, and its IT contractor has a spreadsheet of places to register in Zoom Phone for emergency calling. He would rather load them in bulk than add each one separately, so he looks for a bulk option beneath `/phone/locations` and finds none.

The bulk operation has its own path. The Zoom Phone API batch-adds emergency service locations with this call:

```
POST https://api.zoom.us/v2/phone/batch_locations
```

Its operation ID is `batchAddLocations`. The Phone reference in the partner-built Zoom plugin (anthropics/knowledge-work-plugins) lists it under the Emergency Service Locations tag with the summary "Batch add emergency service locations". It is separate from POST `/phone/locations` (`addLocation`), which adds a single emergency service location. The reference defines no scope for it inline and says to check Zoom's API Hub operation page for the exact scopes before implementation.